Detaching an agent's MCP servers for a single Claude Managed Agents (beta) session takes two coordinated changes in one request when the agent's tools point at those servers. First, the tool list is rewritten without the related `mcp_toolset` entries. Second, the server list is cleared. Skipping the first step while such an entry remains yields a 400 error. Both changes go in `agent_with_overrides`, as `tools` and `mcp_servers`. For an agent with no skills whose only tools are `mcp_toolset` entries, the Python value is:

```python
agent={
    "type": "agent_with_overrides",
    "id": agent.id,
    "tools": [],
    "mcp_servers": [],
}
```